The one IT administrator at a boutique investment firm worries that adopting an AI tool for research will land entirely on her: figuring out which data feeds to hook up, doing the hookup, then teaching twenty analysts to use it.

Customers of Claude for Financial Services don't carry that alone. They get a dedicated implementation team, which helps connect the data sources most relevant to the firm's workflows and provides training on how to get the most value from those integrations. The connections are Model Context Protocol (MCP) connectors that link Claude directly to financial data providers such as Daloopa and S&P Global. The administrator's part is to make sure the firm has valid licenses for the providers it wants and to work with the implementation team on the sources her analysts rely on.